**Worked example: one lab-meeting slide, four steps**

The lesson "Break a workflow down into steps" belongs to AI Fluency for Scientists (beta), a Claude Academy course. It advises newcomers to AI to begin with small, well-defined steps and to take on more ambitious goals as their skills develop. It adds that one step is easier to quality-check than a long and complex workflow.

The lesson's example is a job as a scientist would say it out loud: "Turn this week's measurements of how the cells responded to the drug into one slide for lab meeting." The sentence sounds like one job, yet it says neither what to do first nor how to know that it went right. Pulled apart, it has four steps, each with inputs, a process and outputs.

| Step | Input | Process | Output |
|---|---|---|---|
| 1. Clean the data | Raw measurements | Subtract background readings and remove failed samples | Clean table, removed samples |
| 2. Run the statistics | Clean table | Compare each drug dose with the untreated cells | Test results |
| 3. Make the figure | Clean table, test results | Plot the data and mark significant differences | Figure |
| 4. Draft the slide | Figure, test results, removed samples | Assemble a title, the figure and three lines of text | Draft slide |

Every step does a single thing and can be checked alone. What one step outputs is exactly what a later step needs as input: the clean table from step 1 feeds both step 2 and step 3. The list of removed samples goes from step 1 to step 4, so that the lab can see what was left out. The last output is a draft, and the scientist reads it before anyone else sees it.